**Finding out what an MCP server lets you watch**

Before subscribing to an event, a Model Context Protocol (MCP) client needs to know what the event type is called, which arguments a subscription takes, what the payload looks like and how it can be delivered. Each event type answers with its name, its `inputSchema` for the arguments, its `payloadSchema` and its supported delivery modes. SEP-3415 (created 2026-10-05), the Events extension for protocol revision `2026-07-28` and later, has servers provide these descriptions through `events/list`.